**`terminalSequence` in Claude Code hook output**

`terminalSequence` is a field in the JSON output of Claude Code hooks, added in version 2.1.141 of Anthropic's agentic coding tool.

```
terminalSequence
```

The field lets a hook emit three kinds of signal: desktop notifications, window titles and bells. It allows this without the hook having a controlling terminal.